**Destination selector for permission requests (VSCode)**

The destination selector is a clickable control on permission requests in the Claude Code VSCode extension. Added in version 2.1.3 on January 9, 2026, it let the user choose where the resulting settings were saved. Four destinations were offered: this project, all projects, shared with team, or session only. The change applied specifically to VSCode.